**Q: Am I right that the Operations plugin's skills kick in without me typing a slash command? And which ones are there?**

You're right. In the Operations plugin from Anthropic's anthropics/knowledge-work-plugins repository, skills are domain knowledge that Claude uses automatically when relevant. Slash commands, by contrast, are explicit workflows that you invoke yourself.

The plugin includes six skills:

- `vendor-management`
- `process-optimization`
- `change-management`
- `risk-assessment`
- `compliance-tracking`
- `resource-planning`

Like the plugin's commands, every one of these skills works without any integrations connected.